**Chat Completions as the route into Claude's OpenAI SDK compatibility layer**

`POST /v1/chat/completions`, the Chat Completions endpoint, is the one to use when an official OpenAI SDK calls the Claude API through the OpenAI SDK compatibility layer. In the OpenAI Python SDK the matching method is `client.chat.completions.create`. The Responses API, at `POST /v1/responses`, is not supported by this layer, so conversations for Claude have to be sent as Chat Completions requests.